**Callback host and Callback port**

**Callback host** and **Callback port** are OAuth fields that match a Claude Desktop managed MCP server to the redirect URI registered at the identity provider. The usual redirect URI is `http://127.0.0.1:53280/callback`, which needs neither field. Set them when the registration uses `localhost` or a port other than `53280`, and enter the host and port from that registration. For Microsoft Entra ID both fields stay empty, because Entra accepts any loopback port.